**Finding a plugin by kind in anthropics/financial-services**

Someone looking for the LSEG or S&P Global partner plugins in the anthropics/financial-services repository will find them under `partner-built/`. Skill sources, commands and MCPs (Model Context Protocol connections), grouped by financial services industry (FSI) vertical, sit under `vertical-plugins/`. A named agent, packaged as its own self-contained plugin, lives under `agent-plugins/`. These three folders together make up the repository's `plugins/` directory.